A developer at a farm-equipment marketplace sent a test message from his self-hosted Claude Managed Agents deployment, and the mail relay accepted it. He still wants proof that the running servers loaded the new mail settings after the restart.

The startup log gives that proof. He searches it for this line:

```text
risk detection digest email: on
```

Finding it confirms that the servers use the email settings. It answers a different question from the `check-mail` command, which sends a test email and says whether the SMTP server accepted it. The log line speaks to what the servers themselves are using.

With both results in hand, he moves to the next step and turns on risk detection for his agents. That feature emails the recipients when a daily check finds new high-risk sessions and when it pauses an agent.